# Decision guide: specialist or advisor in a Claude Managed Agents roster

A coordinator in Claude Managed Agents (beta `managed-agents-2026-04-01`) is an agent that directs a team listed in the `agents` roster of its `multiagent` field. Two kinds of roster entry are compared here, and they serve different needs.

**Choose a specialist when a piece of work has to be done.** Searching the web, reading a library of files and calculating prices all call for tools and role-specific instructions. A specialist entry refers to a full agent that has its own model, system prompt and toolset. Since the model is set per agent, one role can run on a different model tier than another.

**Choose an advisor when the coordinator needs a second opinion.** An advisor entry is not an agent. It names a stronger model that the coordinator may consult in the middle of a turn:

```python
{"type": "advisor", "model": "claude-opus-5"}
```

The advisor comes with limits. It has no tools, and the coordinator can neither spawn it nor message it the way it does a subagent. Consultation happens through the coordinator's advisor tool: the platform presents the conversation so far to the advisor model, and the guidance returns into the coordinator's current turn.

**Use both when delegated work should be checked.** The Claude Cookbook's sales-proposal example (May 3, 2026) lists three specialists and one advisor. After the specialists report, the advisor sanity-checks the selected case studies and the framing of the pricing, and only then is the proposal written.

The two kinds can also be told apart in a session's event stream. A consultation shows up as a brief `anthropic.advisor` thread. Its guidance is an `agent.thread_message_received` event with `from_agent_name` set to `"anthropic.advisor"`, whereas a specialist's report carries that specialist's name.